"Thirty sequences on one backbone are one bet, not thirty." That line explains why a binder panel should be structurally varied, with a report stating how the variety was measured. A related rule bars copies: long sequence stretches shared with the target, the target's natural partners, or any binder among the supplied structures and controls disqualify a design, while a broader search for novelty is done by hand afterwards. Both rules belong to Anthropic's Binder Gauntlet guide for de novo miniprotein binder design.